Cut-off replies from Claude Sonnet 5.5 can come from an output limit that was budgeted for visible text alone. The model's thinking draws on the same allowance, even in responses where no thinking content is shown, which leaves less for the answer. Sizing the limit for thinking plus reply avoids the problem. Agentic coding should use the highest value the model allows, 128,000 tokens, together with a streamed response. The request parameter that holds this limit is `max_tokens`.